**One edit adds a line, the other adds a key: forward proxy changes to the MCP tunnel Compose file**

Pointing a Docker Compose MCP tunnel for Claude Enterprise at a forward proxy takes up to two edits, and none if the network has no forward proxy. The tunnel client's service only gains an `HTTPS_PROXY` line beside its existing `TUNNEL_ID` variable. The setup component's service defines no variables yet, so it needs a new block:

```yaml
  setup:
    environment:
      HTTPS_PROXY: http://proxy.example.corp:3128
```

In both services the key is `environment`. Skip the second edit when `setup` was removed in favor of your own server certificate.